**Decision guide: risk detection or another control in self-hosted Claude Managed Agents?**

A self-hosted Claude Managed Agents server offers several security controls, and each answers a different need. They can be used together.

| What you need | Control |
|---|---|
| A decision on each tool call before it executes | Permission policies |
| Credentials kept out of the agent's prompt and sandbox | Credential vaults |
| A limit on which hosts sandboxes can reach | Egress gateway |
| A daily review by Claude of what agents did in their sessions, with alerts and optional automatic pausing | Risk detection |

Risk detection suits three situations in particular:

- **Your agents handle code, credentials, or internal systems.** It can reveal when an agent misuses that access, which spares your team from reading each session history by hand.
- **You want guidance on repairing a problem.** Findings come with a recommended fix.
- **An agent keeps acting in risky ways and you want it stopped.** The server can pause such agents automatically.

Having permission policies does not make risk detection redundant. A policy can allow a call that turns out to be harmful in context. Picture an agent that opens a support ticket, finds text telling it to send the customer list to an external address, and does so with a tool call that the policy permits. No control blocked the action, and risk detection is the feature that lets you learn it happened.